A karaoke venue's setlist-building agent has error alerts wired up, and none fired overnight. Even so, the manager's request from last evening still hasn't begun.

No alert fired because nothing failed. On a self-hosted environment in Claude Managed Agents (beta), a session waits in the queue rather than failing when no worker, the process on your own host that picks up sessions, is claiming work.

The work queue stats show what is happening. Call `GET /v1/environments/{environment_id}/work/stats`, or `ant beta:environments:work stats` from the CLI, from outside the worker host with the organization API key. Two fields matter: `workers_polling` counts workers that polled in the last 30 seconds, and `depth` counts items waiting to be claimed. In C# and Go they are `WorkersPolling` and `Depth`. Alerting on liveness with the first and on backlog with the second catches this case.